Amara is founding a fitness app in which trainers and clients see each other on video inside her own screens. These sessions are her product's own calls, not Zoom meetings. She has not yet chosen between Flutter and React Native and wants to know whether either choice is covered.

Both are covered by the partner-built Zoom plugin for Claude, found in Anthropic's knowledge-work-plugins repository. Its `zoom-general` skill lists two use cases for custom mobile video sessions. Flutter Video Sessions pairs `zoom-video-sdk-flutter` with `zoom-oauth`. React Native Video Sessions pairs `zoom-video-sdk-react-native` with `zoom-oauth`.

The Video SDK family suits her case because the skill's guardrail says to use `zoom-video-sdk` only for a custom session product rather than a Zoom meeting. Once she picks a framework, she reads `use-cases/flutter-video-sessions.md` or `use-cases/react-native-video-sessions.md`.